**Brief the deployment's operator** is a step in setting up a Keycloak realm for workload authorization grants from self-hosted Claude Managed Agents. In the briefing, the Keycloak administrator has the operator list one entry for the realm: the full URL of the MCP server that the realm was created for. No other server may be located under that URL's path.